To choose a model for a beekeeping journal app, where Claude tidies hive-inspection notes inside their files, a developer planned a side-by-side trial. First he needed to know which candidates could take part, and several names on his shortlist were new to him.

The app relies on Claude's text editor tool (`str_replace_based_edit_tool`), which lets Claude view and modify text files. Besides several Claude 4-series models, it is supported by:

- Opus: `claude-opus-5`, `claude-opus-5-5`, `claude-opus-5-6`
- Sonnet: `claude-sonnet-5`, `claude-sonnet-5-5`, `claude-sonnet-5-6`
- Haiku: `claude-haiku-5-5`
- Fable: `claude-fable-5`, `claude-fable-5-1`, `claude-fable-5-2`
- Mythos: `claude-mythos-5`, `claude-mythos-5-1`, `claude-mythos-5-2`, `claude-mythos-preview`

For the trial, he puts each identifier in the `model` field of a Messages API request, includes the tool in `tools` with type `text_editor_20250728`, and lets the journal app execute the file commands that come back.